The create-cowork-plugin skill, which Anthropic publishes in its knowledge-work-plugins repository to guide the creation of Claude Cowork plugins, recommends an imperative writing style for the instructions inside skills. Imperative here means verb-first: each instruction opens with the action to take. The skill shows the difference with a pair of sentences, preferring "Parse the config file" over "You should parse the config file".